# How to Add the `resource` Parameter to an MCP Client

A Model Context Protocol (MCP) client that uses HTTP authorization under specification version 2026-07-28 MUST implement Resource Indicators for OAuth 2.0 (RFC 8707). A resource indicator is the `resource` parameter, which explicitly states the target resource for which a token is being requested.

1. **Decide which MCP server the token is for.** The parameter MUST identify the MCP server that the client intends to use the token with.

2. **Work out that server's canonical URI.** The value MUST be in canonical form. MCP defines the canonical URI as the resource identifier specified in RFC 8707 Section 2, and it aligns with the `resource` parameter in RFC 9728 (OAuth 2.0 Protected Resource Metadata). Clients SHOULD give the most specific URI that they can for the server.

3. **Encode the URI and put it in the authorization request.** This is the request that the browser carries to the authorization server, the component that issues access tokens. For an MCP server at `https://mcp.example.com`, the request includes:

   ```
   &resource=https%3A%2F%2Fmcp.example.com
   ```

   The colon appears as `%3A` and each slash as `%2F`.

4. **Include it again in the token request.** This second request exchanges the authorization code for an access token. The requirement covers both authorization requests and token requests, so a client that sends `resource` in only one of them does not conform.

5. **Send it unconditionally.** MCP clients MUST send `resource` regardless of whether authorization servers support it. The client needs no branch that first tests for support and then drops the parameter.

These steps apply to HTTP-based transports. Implementations on the STDIO transport SHOULD NOT follow the MCP authorization flow and should retrieve credentials from the environment instead.